A catering company's event-quote agent does most of the work itself and gets a second opinion on tricky menus through the advisor tool in `tools`. Hoping to change how that second opinion is reasoned, the developer edits the request's thinking settings:

```json
{"thinking": {"type": "adaptive"}}
```

The edit lands on the other party. In a Claude API request that includes the advisor tool, `thinking` applies to the executor only, meaning the model that carries out the request and consults the advisor. The advisor isn't configured by this field.

The developer should choose `thinking` for the executor's needs and within what the executor's model accepts. With Claude Sonnet 5 as the executor, for example, `"adaptive"` and `"disabled"` are accepted, while `"enabled"` returns a 400 error.